# Code review: attachment handling for a claims service (Claude API, Python SDK)

**Submitted code**

```python
photo = Image.open("assets/damage_photo.jpg")   # later base64-encoded at native size

r = client.messages.create(
    model=MODEL,
    max_tokens=256,
    messages=[{"role": "user",
               "content": f"claims_ledger.csv:\n{LEDGER.read_text()}\n\n{QUESTION}"}],
)
```

Here `LEDGER` is a `Path` to a large CSV and `QUESTION` asks for one total.

**Comment 1: the photo goes out at full resolution.** Image tokens scale with pixel area. Add a Pillow step and send the copy:

```python
thumb = photo.copy()
thumb.thumbnail((1280, 720))
```

The Claude Cookbook's cost optimization guide used these two lines, and they reduced a 2048x1536 photo to 960x720.

**Comment 2: the whole ledger is pasted into the prompt.** Upload it once through the Files API. The call shown in that guide, dated August 9, 2026, takes a tuple of filename, bytes and MIME type under the beta namespace:

```python
uploaded = client.beta.files.upload(
    file=(LEDGER.name, LEDGER.read_bytes(), "text/csv"),
)
```

Keep `uploaded.id`, since later requests identify the file by it.

**Comment 3: mount the file into the code execution sandbox.** The guide's request had three parts working together: the beta header, the tool entry, and a `container_upload` block beside the question.

```python
r = client.messages.create(
    model=MODEL,
    max_tokens=2048,
    extra_headers={"anthropic-beta": "files-api-2025-04-14"},
    tools=[{"type": "code_execution_20260120", "name": "code_execution"}],
    messages=[{"role": "user", "content": [
        {"type": "container_upload", "file_id": uploaded.id},
        {"type": "text", "text": QUESTION},
    ]}],
)
```

**Comment 4: plan for PDF attachments.** If this service later accepts PDFs, give them the same treatment. Upload the file so Claude can extract the needed pages or passages, and do not place every rasterized page in context.